After adding a credential to a Claude Tag Bundle, save the `apc_` value in the response's `id` field, because subsequent requests depend on it. Alongside it come `bundle_id`, `display_name`, `allowed_hosts`, `path_prefixes`, `auth`, `read_only`, `last_used_at`, `created_at` and `updated_at`. No secret comes back, so a `bearer` credential's `auth` looks like this:

```json
{
  "type": "bearer",
  "headers": [{ "name": "Authorization" }]
}
```

The Claude Tag API, a beta restricted to Claude Enterprise organizations, labels the full response object with `type` set to `bundle_credential`.